Suppose one Claude Code hook should run for both the `Edit` and `Write` tools. Listing the two names as a JSON array looks natural, but a hook written that way never fires, and under the `PreToolUse`, `PermissionRequest`, or `PreSkillShellCommand` events it also stops every other hook in the same file from loading. Claude Code expects one string with the tool names separated by a pipe character, so the working value for the hook's `matcher` field is `"Edit|Write"`.